Devon, an operations lead at a publishing house, made his Claude Enterprise choices one meeting at a time. He now has separate notes on groups, costs and measurement with nothing tying them together, and his manager has asked what the team will do if another product appears later.

Both concerns match lesson titles in "Your rollout", the final part of the Claude Academy course "Deploying Claude Enterprise with confidence: The five decisions that shape your rollout". That part has two lessons. "How the decisions connect" comes first, and "When a new product arrives" comes second.

Devon would open "How the decisions connect" for his scattered notes and "When a new product arrives" for his manager's question. "Your rollout" follows the Visibility part, and "When a new product arrives" is the last lesson before the course quiz.